**Q: I gave my Agent SDK agent the prompt "improve this codebase" with no limits configured, and it kept going for ages. Shouldn't it have cut itself off?**

Without a turn or budget limit, the Claude Agent SDK loop (TypeScript or Python) runs until Claude finishes on its own, meaning until it produces a response with no tool calls. That is fine for well-scoped tasks, but an open-ended prompt such as "improve this codebase" can run long. To bound the run, set `max_turns` / `maxTurns` to cap the number of passes through the loop, or set `max_budget_usd` / `maxBudgetUsd` to cap them based on a spend threshold. A budget is a good default for production agents.